**Walkthrough: one request through the Microsoft 365 connector for Claude**

Consider a member of a Claude Enterprise organization that blocks certain Microsoft Purview sensitivity labels. Using a work account from the connected tenant, she asks Claude to summarize files and email about a project.

**Authorization.** Her sign-in, protected by PKCE (Proof Key for Code Exchange), produced an access token for the connector's MCP server. The server exchanges it for Microsoft Graph API access with confidential client credentials through the OAuth 2.0 On-Behalf-Of (OBO) flow. She and her Claude client have no access to the OBO tokens; only the MCP server does. The Claude backend encrypts access and refresh tokens while caching them.

**Search and listing.** Blocked items drop out of search results when Microsoft's search index holds the label. If it doesn't yet, a blocked file's name can appear, as can a blocked email's subject, sender, recipients, and date. The connector removes any short file excerpt from Microsoft's results before Claude sees it. A SharePoint or OneDrive folder list still shows a blocked file's name, size, modified time, and link, whereas a mail folder list omits blocked email and email with an undeterminable label.

**Label check.** For a SharePoint or OneDrive file, the label is read first and the download follows. For an email or attachment, the connector's server has to retrieve the item to read the label, and it withholds the item from Claude when the label is blocked or can't be determined.

**Afterward.** Content was retrieved only for this active query, and the request's data flow is cleaned up after the response. Tool call results that belong to the stored chat are retained. Any file copy Claude saved survives the cleanup.